**Q: I've used the S&P Global tear-sheet skill a few times and I'm curious how it checks margins and growth. What happens if a margin doesn't agree with the raw numbers?**

The raw components win. During the calculation pass (Step 3b) of the tear-sheet skill, part of the S&P Global plugin in anthropics/financial-services, Claude is told to verify identities such as EBITDA Margin = EBITDA / Revenue and Gross Margin = Gross Profit / Revenue. Where a margin doesn't match the raw numbers, the instruction is to use the computation from raw components.

Growth rates get a similar check: Claude verifies that year-over-year (YoY) growth = (Current − Prior) / Prior. The skill also says not to rely on pre-computed growth rates when the underlying values are available.